A gateway signs up a logistics firm, and the firm's dispatchers, analysts and managers all send requests through it to the Claude API. How many registrations does end-customer attribution call for? One. The gateway's customer is the firm, so all of those requests carry the firm's single `uprof_` ID, and no ID is created for individual staff members. This rule of one per company applies to user profiles, which are created with `POST /v1/user_profiles`.